A pilot with a dozen participants doesn't fit a Linked billing app on Claude Platform (beta) that hasn't gone live, because no more than 10 people can be named to try it. Spending in that period is bounded too: each person linking an organization has to choose a cap of no more than $50 USD per month. The headcount limit comes from the app's own **Test users** list in the Claude Console.